After rewriting the tools for a hotel chain's staff assistant, Aiko tries three questions by hand and tells her manager it feels better. Her manager asks for a number.

What she needs is an eval: a fixed set of test questions with known right answers, run against Claude and scored. For tool use with the Claude Messages API, an eval shows whether new tool definitions (the JSON blocks that describe each tool) are better than the old ones. To check tool selection, Aiko collects questions that front-desk staff would ask and labels each with the right tool calls. She then runs the same questions twice on the same model, once with each set of tools, and compares the scores. A Claude Academy demo recorded in September 2026 followed this procedure with 30 employee questions on Claude Sonnet 5 (`claude-sonnet-5`).